**Questions and answers for maintainers of legal-response templates**

These answers concern the `/legal-response` skill in Anthropic's Legal Productivity Plugin, which generates replies to common legal inquiries from templates.

*What appears at the top of a template?*
The skill's markdown format begins with the name, category, version, last reviewed date and approver:

```markdown
## Template: {{template_name}}
**Category**: {{category}}
**Version**: {{version}} | **Last Reviewed**: {{date}}
**Approved By**: {{approver}}
```

*Which sections come after the header?*
In order, they are Use When, Do NOT Use When (Escalation Triggers), Variables, Subject Line, Body, Follow-Up Actions and Notes. The Variables section is a table with columns for the variable, its description and an example.

*What has to happen before a template is used?*
Three of the seven lifecycle stages come first. The template is created, then reviewed and approved by the legal team, and then published to the template library with metadata. Use is the fourth stage, followed by feedback, update and retirement.

*What does the feedback stage watch for?*
It tracks the occasions on which a template gets modified while in use, and the aim is to spot ways of improving the template. The skill also tells Claude to suggest updates when a user modifies a templated response.

*When is a template revised?*
The update stage names three kinds of change that call for revision: changes in laws, in policies or in best practices.

*What becomes of a template that no longer applies?*
It reaches the final stage, retirement, and is archived.